**Why a Windows plugin hook sees `C:/Users/you/...`**

Bash treats a backslash as an escape, which matters for a Windows path such as `C:\Users\you\...`. To avoid that misreading, Claude Code passes the plugin's path as `C:/Users/you/...` to any plugin hook running through Git Bash, which is where shell-form hooks run by default on a Windows machine that has Git Bash installed. The value arrives in `${CLAUDE_PLUGIN_ROOT}`. This form works for native Windows binaries, MSYS tools, and Bash builtins. A hook script that depends on backslashes in the path fails.